**The Outcomes extension for the Linear bridge**

Outcomes is an optional extension for the Linear × Claude Managed Agents bridge in anthropics/claude-quickstarts. It is a rubric-graded iterate loop. To enable it, the bridge sends the Managed Agents session a `user.define_outcome` event instead of a `user.message` event. The quickstart's CLAUDE.md lists Outcomes among the extensions that Claude offers after the base bridge works, and it points to the `/claude-api` skill's `shared/managed-agents-*.md` docs for the exact event shape.